**Two token numbers, and they disagree. Which goes in the cost dashboard?**

*One is my sum of `estimated_tokens` from the stream, the other comes from `usage`. Claude API, thinking on.*

Put `usage` in the dashboard. It is where the Claude API reports billed tokens.

The `estimated_tokens` field has a different purpose. It's a beta addition to `thinking_delta` events, enabled by the `thinking-token-count-2026-05-13` header, and it exists so that you can show how much Claude has thought so far. Every value is an approximate count of reasoning tokens since the last estimate, so adding them up yields an approximate total and not the billed count. Measuring the summary text won't get you the billed figure either: with `display: "summarized"`, output tokens count the full thinking and not the summary.